Placing a note between lines 4 and 5 of a stored file means giving the position 4, because the text goes after the numbered line. Claude would send this request through the Claude API memory tool for your application to execute:

```json
{
  "command": "insert",
  "path": "/memories/progress.txt",
  "insert_line": 4,
  "insert_text": "- Next steps defined\n"
}
```

Position `0` is how the start of the file is addressed. After the write, the recommended confirmation reads `The file /memories/progress.txt has been edited.` The command is `insert`, the position field is `insert_line`, and the content field is `insert_text`.